# Backlog triage: four Claude API tickets for a Java team

Each ticket below came in as a one-line request. The triage notes give the endpoint and the Anthropic Java SDK types that the work needs.

**"Let the assistant search the web. We run on Vertex."**
Endpoint: non-beta, `client.messages()`. The platform decides the class, and Vertex takes `WebSearchTool20250305`. The same class serves older models and Foundry deployments hosted on Azure. Outside those cases, `WebSearchTool20260318` from `com.anthropic.models.messages` provides dynamic filtering on Claude 4.6 and later models, Fable and Mythos among them.

**"Connect Claude to our MCP server."**
Endpoint: beta, `client.beta().messages()`. The MCP connector is finished when the request has both the server and a toolset carrying the server's name:

```java
.addMcpServer(...)
.addTool(BetaMcpToolset.builder().mcpServerName(...).build())
```

**"Turn on context editing with an input-token trigger."**
Endpoint: beta. Pick `BetaClearToolUses20250919Edit` or `BetaClearThinking20251015Edit` as the strategy, and pass the `BetaContextManagementConfig` to `.contextManagement(...)`. Plan for a separate `BetaInputTokensTrigger` object, since the edit builder accepts a built trigger and offers no `.inputTokensTrigger(N)` method.

**"Add memory and tool search."**
Endpoint: non-beta. Both classes live in `com.anthropic.models.messages`. Of the two builders, only the regex tool search one sets a type:

```java
.addTool(MemoryTool20250818.builder().build())
.addTool(ToolSearchToolRegex20251119.builder()
    .type(ToolSearchToolRegex20251119.Type.TOOL_SEARCH_TOOL_REGEX_20251119)
    .build())
```

The two beta tickets import `MessageCreateParams` from `com.anthropic.models.beta.messages`, and the other two import it from `com.anthropic.models.messages`.